**So once my pull request to claude-for-legal is in, my connector ships to every user of that plugin by default, right?**

No, default inclusion depends on testing. According to CONNECTORS.md in Anthropic's anthropics/claude-for-legal repository, the maintainers test a submitted MCP connector against the plugin workflows before merging. Connectors that pass two kinds of checks, retrieval-quality and injection-resistance, go in the plugin's default `.mcp.json`, the file listing the connectors that ship with it. Other connectors take a second route: they are documented in the plugin README, and users add them themselves. A submission to Claude for Legal can therefore end up either as a default connector or as a documented option.